**Setting up and editing a telemetry destination from Rust**

Setting up a telemetry destination for an organization is a `POST` to `/v1/organizations/telemetry_destinations`. Afterwards, `/v1/organizations/telemetry_destinations/{destination_id}` takes a `GET` to read that destination and a `POST` to modify it. All three responses are typed `TelemetryDestination`. Anthropic's Rust SDK names the calls `create(TelemetryDestinationCreateParams)`, `retrieve(TelemetryDestinationRetrieveParams)` and `update(TelemetryDestinationUpdateParams)`, and groups them under `client.organization().telemetry_destinations()`.

```rust
// params: TelemetryDestinationCreateParams
client.organization().telemetry_destinations().create(params).await
```